**Model preservation after retirement**

Model preservation post-retirement is something Anthropic says it is taking early steps toward ensuring for Claude models. Beyond those steps, Anthropic aims someday to make past models publicly available again in some form. This is a stated aim rather than a current offering: at present, maintenance overhead and capacity constraints do not allow Anthropic to keep past models publicly available after they are retired.